**Self-test: investigating latency in a Claude API workload**

**1. You are reading an agent's code for latency and have noted what each call sends, whether it is cached, and how many calls a task makes. What remains?**
Three things: what happens between the calls, what the model writes (thinking counts as part of that), and what the user sees during the wait. With those, the four questions of a latency code review are covered.

**2. A colleague has written timers for Claude API calls. Where should they live?**
In the runner of the project's eval, the harness that executes the quality tests. Where the application has no logging of its own, the timing code goes behind a flag.

**3. An investigation ends with nine observations in no order. Is it finished?**
No. The expected result is a statement of which term of the latency equation is largest, meaning which component contributes most to the time per completed task, together with the evidence for it. "Many model calls in one loop, as the agent loop code shows" is a finding of that kind.

**4. Your list of levers (changes that could cut the wait) has four entries, and a reviewer calls it incomplete. How do you respond?**
Levers are matched to the shape of the workload, and most do not earn a place on a given one. Message threads, for example, address a long, growing conversation uploaded again on every call, and are skipped for one-call tasks. Four levers with a reason each serve better than an exhaustive catalogue.

**5. The developer who owns the application wants one more lever listed and another removed, purely from interest. Is that acceptable?**
Yes. Their interest is sufficient grounds in both directions.